**`BetaServerToolsCapability`**

`BetaServerToolsCapability` reports web search and code execution tool support for a model in the Claude platform's beta Models API, with one entry per tool. The entries are `web_search` and `code_execution`, each a `BetaCapabilitySupport` object holding a `supported` boolean, and there is also an overall `supported` boolean. A tool's entry is true when the model supports at least one version of that tool, not necessarily every version.

```json
{
  "code_execution": {"supported": true},
  "supported": true,
  "web_search": {"supported": true}
}
```